**Q: A colleague says the API pins a conversation to the fallback model for an hour after the first refusal, then lets go. Is that right?**

Two parts of that need correcting. The behavior is sticky routing, part of the Claude API's server-side fallback beta: after a fallback model answers a refused request, later requests in that conversation that set `fallbacks` go straight to it.

First, the period of about 1 hour runs from the latest request that sticky routing served, so each served request restarts it. Second, nothing is pinned. The routing is best effort, and the requested model can run again at any moment, including inside that hour.

Write your code to accept an answer from either model. A `fallback_message` entry in `usage.iterations` tells you that a fallback model ran.